Three colleagues need to revisit their setup for different reasons. Sam has moved from a law firm to an in-house role and wants to start over, Ines wants to redo only one part, and Karl has just added a connector and wants to see whether it is picked up. The legal-builder-hub plugin in Anthropic's anthropics/claude-for-legal repository handles these cases through options on its setup interview:

```
/legal-builder-hub:cold-start-interview --redo
/legal-builder-hub:cold-start-interview --redo <section>
/legal-builder-hub:cold-start-interview --check-integrations
```

Sam uses the first, which runs a full re-interview. Ines uses the second, which re-interviews one part. Karl uses the third, which re-checks what is connected. It is meant for use after adding or removing an MCP connector, and it updates the `## Available integrations` table without touching his role or practice profile.